When two revisions of a document give different requirements, a nonconformance report should show both and say which the part was manufactured against, rather than quietly adopting the newer one. The revision that matters for the citation is the one used to build the part, even when a later one is now current. Claude receives these instructions from ncr-writeup, one of the skills in Anthropic's Claude for Manufacturing plugin.